**Q: Is Rwanda working with Anthropic? What does it want out of that?**

Anthropic's Claude for government page carries a testimonial about Rwanda, with no speaker named, that refers to a partnership. It begins: "This partnership with Anthropic is an important milestone in Rwanda's AI journey." The speaker then states a goal of continuing to design and deploy AI solutions that can be applied at a national level. Three aims are named for those solutions: to strengthen education, advance health outcomes, and enhance governance. The testimonial adds that this work is to be done "with an emphasis on our context."